An estimator at a machine shop approved the estimating model for a bracket on Monday. On Thursday the customer sent a new drawing revision with a moved hole pattern, and she wondered whether Monday's approval still held.

In the rfq-to-quote skill of Anthropic's Claude for Manufacturing plugin, it does not. A revised drawing re-runs step 7, the design step that builds the internal estimating model, for every line the revision touches. Each of those lines gets a new model, a new geometry estimate and a new Gate 3, the stop at step 8 where the estimator confirms the model, tolerance reading, datum assumptions and operation list. Monday's yes covered the previous revision and nothing else. Hours and price for the bracket follow from her new confirmation.